Mei, a backend engineer, has already decided what her new Claude Code plugin addition should do and which supporting files it needs. She now wants the folders laid out in one go. The skill-development skill in the plugin-dev plugin (anthropics/claude-plugins-official) gives this command as step three, "Create structure", of its implementation workflow:

```bash
mkdir -p skills/skill-name/{references,examples,scripts}
```

Here `skill-name` is a placeholder, so Mei replaces it with her skill's own name. The result is a directory under `skills/` with three subdirectories. `references/` holds detailed documentation that Claude loads into context as needed, `examples/` holds working code, and `scripts/` holds utilities. The command creates directories only. Writing SKILL.md, the one file every skill requires, is step four, and adding the contents of the three subdirectories as needed is step five.